Kwame administers cloud accounts for an insurance company. A colleague who wants to send a large set of claim summaries to Claude in one go asks him for an Anthropic API key to paste into a curl command aimed at the company's Claude Platform on AWS endpoint.

The curl example for creating a Message Batch on Claude Platform on AWS uses no such key. It is signed with AWS SigV4, the AWS request-signing scheme, using AWS credentials:

```bash
--aws-sigv4 "aws:amz:$AWS_REGION:aws-external-anthropic" \
--user "$AWS_ACCESS_KEY_ID:$AWS_SECRET_ACCESS_KEY" \
-H "x-amz-security-token: $AWS_SESSION_TOKEN"
```

The `--aws-sigv4` option names the region and the service `aws-external-anthropic`. The `--user` option carries the access key ID and secret, joined by a colon. The session token travels in the `x-amz-security-token` header. Kwame supplies those AWS values, and his colleague sends the POST to `/v1/messages/batches` on the AWS host.